Model access in a Claude for Government organization depends on holding a seat, so a user without one cannot use the models. Seatless people fall into two cases. Someone new from the organization's directory who was held back by a full seat tier isn't added yet. Anyone else who lacks a seat is in the organization with no model access, and the name for that state is **Unassigned**.